Nadia runs an online candle shop. Her sales numbers live in one system, her ad spend in another, and her email results in a third, and she would like to ask Claude about all of them without pasting spreadsheets into a chat.

Polar Analytics is a plugin in the Claude marketplace aimed at this situation. Its listing opens with the line "Bring all your data in one place & connect it to Claude," which sums up the two things it does: it gathers a commerce brand's data in a single place, and it links that data to Claude. Polar, the company behind it, calls itself "the trusted data layer for commerce brands." That description is Polar's own. Nadia can start from the listing page at claude.com/marketplace/plugins/polar-analytics, where an "Add to Claude" link opens in a new tab.